A `pg_stat_activity` check is the first step of starting a new release of self-hosted Claude Managed Agents on Kubernetes. Look at it in your database and confirm that it shows no long-running query and no long-running transaction. Either one can block the migration, the schema change that the new release applies before your server starts. Upgrade the server chart after the check comes back clear:

```bash
helm upgrade cma-server kubernetes/server/chart --namespace cma-server -f cma-server-values.yaml --wait
```